**The `aws_region` argument of Python's `AnthropicBedrock`**

`aws_region` sets the AWS region that the Python `AnthropicBedrock` client sends Claude requests to on Amazon Bedrock (`bedrock-runtime`). Paired with a `us.` model ID, the value `us-west-2` reaches the US regional endpoint (CRIS):

```python
from anthropic import AnthropicBedrock

client = AnthropicBedrock(aws_region="us-west-2")

message = client.messages.create(
    model="us.anthropic.claude-opus-4-6-v1",
    max_tokens=256,
    messages=[{"role": "user", "content": "Hello, world"}],
)
```

Models numbered 4.6 or lower, including this one, don't support API version `2026-10-21` on Bedrock. The latest SDK sends that version by default, which can return a 400 error, so install the earlier major version with `pip install -U "anthropic[bedrock]<2"`.